**Every plugin tool is blocked in Claude Desktop**

A sales team reports that none of the tools from company plugins run in Claude Desktop anymore. The administrator had meant to restrict only a few.

The key responsible is `orgPluginSettings`, which sets permissions for plugin-delivered MCP tools. Claude Desktop v1.40609.0 (2026-08-27) published it as an array and deprecated the `{ "mcpServers": {…} }` record form. After October 7, 2026, 12:00 PM Pacific Time, the record is rejected, and every plugin-delivered MCP tool is blocked until the value is rewritten. The array form looks like this:

```json
"orgPluginSettings": [
  {
    "serverName": "crm",
    "tools": [
      { "toolName": "update_record", "permission": "ask" }
    ]
  }
]
```

Versions matter for the rollout. Desktop 1.15200.0 and later read the array, while older desktops ignore it and enforce no tool locks.